**We're on Claude Enterprise, and a colleague told me Anthropic is handing out Code Review credits that we can use any time before mid-January. Is that right?**

Partly. When Claude Code's Code Review became generally available on October 15, 2026, Anthropic announced that eligible Claude Enterprise organizations could claim at least $10,000 in Code Review credits. January 15, 2027 is the deadline for claiming them, and it does not mark the end of a usage period. The usage clock is separate and shorter: the credits expire 30 days after your organization claims them. The offer is limited to eligible Enterprise organizations, and Anthropic states that terms apply.